**What kinds of tools can the product-management plugin in anthropics/knowledge-work-plugins connect to? A full list would help.**

The plugin defines ten connector categories. Each one has a placeholder, written with two tildes, that the plugin's files use to refer to whatever tool you connect for that purpose:

- Calendar: `~~calendar`
- Chat: `~~chat`
- Competitive intelligence: `~~competitive intelligence`
- Design: `~~design`
- Email: `~~email`
- Knowledge base: `~~knowledge base`
- Meeting transcription: `~~meeting transcription`
- Product analytics: `~~product analytics`
- Project tracker: `~~project tracker`
- User feedback: `~~user feedback`

Every placeholder is simply the category name in lowercase after `~~`, with spaces kept in the names that have two words.